**Q: What is PR Steward outright blocked from doing on GitHub?**

When a PR Steward session in an Anthropic-hosted environment acts as its GitHub App, Anthropic's service refuses these requests:

- Approving a pull request
- Changing branch protection, rulesets, or statuses
- Writing check runs
- Deleting a branch
- Pushing tags

PR Steward is the agent that works on a team's open pull requests, and these refusals come from Anthropic's service, separately from your GitHub branch rules. Other requests aren't on this list. Merging, turning on auto-merge, force-pushing, pushing to another branch, and dismissing a review are allowed by the service and left to GitHub's branch rules. Self-hosted environments are covered separately.